A developer is building an agent that repairs failing builds in a web project. She sketched two home-made functions: one to run commands while keeping state between them, and one to open and patch source files.

The Claude API has ready-made definitions for both. The bash tool (`bash`) runs shell commands in a persistent session that maintains state, which suits a sequence of install, build, and test steps. The text editor tool (`text_editor`) views and modifies text files to debug, fix, and improve code. Both are Anthropic-schema client tools: Anthropic publishes their schemas and trains Claude on them, so she can drop her own schema drafts. She still writes the execution side. When Claude Opus 5.6 (`claude-opus-5-6`) returns a `tool_use` block, her application runs the command or applies the edit, then sends the outcome back as a `tool_result`.